Before getting her hopes up, a property manager wants to know whether her tenant software can be reached through Zapier at all. Under the build-connector skill in Anthropic's small-business plugin, Claude calls `discover_zapier_actions` with the exact product name and reads back the read, write and search action totals along with the category. An empty result means the app isn't on Zapier, and the skill continues with `discovery.md`, section 3.

If the app is found, the call supplies `selected_api`, the value that identifies the app in later Zapier calls. The skill requires it to come verbatim from this call, never guessed or constructed. Zapier's own example shows why: Gmail is `GoogleMailV2CLIAPI`, not `GmailCLIAPI`. A value assembled from the product name would have been wrong in that case.